**Am I right that reports from the anthropics/financial-services earnings command are meant to carry somewhere between eight and twelve charts?**

That's correct. The earnings command in the equity-research plugin of Anthropic's anthropics/financial-services repository calls for 8-12 charts, and its quality checklist requires all of them to be embedded in the report before delivery. The named chart types are quarterly revenue progression, quarterly EPS (earnings per share) progression, margin trends, revenue by segment, a beat/miss summary of results against consensus, estimate revisions, and valuation charts. The checklist also says that every figure and table must have a source citation.